# Whom to ask at Anthropic: a directory for retention and HIPAA requests

Several Claude API data handling questions can't be settled from code or from a Claude Console setting. Terms used below: a Covered Model requires 30-day data retention unless your organization qualifies for zero data retention; Legacy ZDR is the legacy zero data retention arrangement; PHI is protected health information; a BAA is a Business Associate Agreement.

| Situation | Route | Until it is settled |
|---|---|---|
| You require a negotiated or custom BAA | Anthropic sales team | Anthropic executes the BAA and enables HIPAA readiness |
| Claude Mythos 5, 5.1 or 5.2 returns a 404 `not_found_error` | Account team, to confirm model access | Don't turn on retention yet |
| PHI must go to a model that requires 30-day retention | Anthropic support or account team, about a separate HIPAA-ready organization | Send no PHI before they confirm it's ready |
| You want Claude Fable or Claude Mythos 5, 5.1 or 5.2 under Legacy ZDR | Express authorization from Anthropic | The models are not available |
| You want Claude Opus 5.6 under Legacy ZDR | Check whether your organization is eligible | Not every Legacy ZDR organization is eligible |

**On the 404.** The Claude API uses this code for Claude Mythos models when your retention configuration misses the requirement, yet it can equally signal that you lack access. If access is the cause, enabling retention doesn't address it.

**On exemptions.** If your organization already has Legacy ZDR, you can apply for a data retention exemption to use supported Covered Models under it. The exemption is for internal use, and the application covers the Claude API, Claude Platform on AWS, and Claude Models on Google Cloud (Anthropic managed).